A parent organization is the level that a Claude Enterprise organization normally belongs to, and it can hold several linked organizations. This structure matters for Enterprise Admin API keys. Most scopes act only on the organization in which the key is created. Three kinds can reach further: Compliance API scopes, group scopes (`read:rbac_groups` and `write:rbac_groups`), and the audit scope (`read:org_audit`).